"Cover every request path" is a best practice for refusal fallback on Claude Platform, where fallback resends a request to a different model once a safety classifier has declined it. Four kinds of path are easy examples: retry handlers, background workers, subagents, and model calls made inside your tools. Each of these needs a fallback of its own, so review them one at a time.